The sign_out endpoint of the Claude Admin API is a beta feature that Anthropic announced in the Claude changelog on Nov 5, 2026. It is for Claude Enterprise accounts. With one API call, an organization can sign one of its members out of Claude. The call does not remove that person from the organization, so their membership is unchanged after it runs.